Lena, a magazine editor, asked Claude in the #editorial Slack channel to find a free slot on her calendar, and it worked. Her colleague Tom copies her message word for word and wonders whether Claude will now read Lena's calendar again.

It won't. Lena's calendar is a personal connector, a tool added to her own claude.ai account, and Claude Tag uses personal connectors only while working on a request that their owner made. Someone else's request doesn't control or use them, even in a shared channel.

For Tom's copy of the message, Claude can offer to use the calendar connected on Tom's own claude.ai account. To get that offer, he needs his calendar added there as a connector. Claude then asks Tom for approval in a prompt that only he sees.